**Grouping keys for Managed Agents analytics**

*Need a programmatic breakdown of Claude Managed Agents usage, one view per agent, one per session. Which API? Which fields?*

Use the Usage and Cost Analytics API. Group by `agent_id` for the per-agent view, and group by `session_id` for the per-session view. Take care with the names, because a similarly titled legacy Usage and Cost API also exists. Session usage shows up in that older API's usage report too, where grouping by `account_id` or `service_account_id` tells you which account the usage is reported under. For questions framed as "how much did this agent or this session use," the Analytics API is the one to call. Managed Agents itself is in beta.